**Decision guide: tool runner or manual loop, then Zod or JSON Schema in TypeScript**

A TypeScript developer adding tools to a Claude API application makes two choices.

*First, who drives the loop?* The tool runner is a beta SDK helper that repeats the cycle of tool call, execution and result on your behalf. The alternative is the manual loop, where your code handles each tool call and result. Pick the manual loop in any of three cases: a human must approve calls, you need custom logging, or execution depends on a condition. Otherwise the tool runner saves you from writing that cycle.

*Second, how are tools defined?* The Anthropic TypeScript SDK has two helpers for tool runner tools. Both are type-safe, and both take `name`, `description`, `inputSchema` and `run`.

| | `betaZodTool()` | `betaTool()` |
|---|---|---|
| Import path | `@anthropic-ai/sdk/helpers/beta/zod` | `@anthropic-ai/sdk/helpers/beta/json-schema` |
| `inputSchema` | A Zod object, `z.object({...})` | JSON Schema, such as `type`, `properties`, `required` |
| Dependency | Zod 3.25.0 or higher | No Zod needed |
| Validation of Claude's input | Zod validation | None at runtime |
| Status | Recommended | Alternative |

Choose `betaZodTool()` by default, provided the project can use Zod 3.25.0 or a later version. Choose `betaTool()` when you want to describe inputs in JSON Schema and avoid Zod. That choice has a cost: the input Claude generates is not checked at runtime, so any validation you need belongs inside the `run` function.